**Q: I run many instances of my Zoom integration. I assume jobs like refreshing the access token should sit behind some shared lock so only one instance does them. Is that right?**

That's right. The Zoom plugin's distributed meeting fallback reference (anthropics/knowledge-work-plugins) recommends a distributed lock, one shared across instances, for shared singleton jobs. It names two: token refresh rotation and the reconciliation scheduler leader, the instance that runs REST polling to repair meeting state after delayed or missed webhooks.

Its examples apply the advice to both jobs. The token broker takes the lock key `zoom:s2s-token:refresh` before it fetches a new token, and the reconciliation scheduler runs under the key `zoom:reconcile:leader`. For the token broker, the reference lists Redis or a Postgres advisory lock as options.